**Claude Fable, Mythos, Opus and Sonnet versions without forced tool use**

Eight models on the Claude API don't accept forced tool calls:

* Claude Fable 5.2 and Claude Fable 5.1
* Claude Mythos 5.2 and Claude Mythos 5.1
* Claude Opus 5.6 and Claude Opus 5.5
* Claude Sonnet 5.6 and Claude Sonnet 5.5

A forced call is a Messages API request whose `tool_choice` has the type `any` (call one of the provided tools) or `tool` (call the named tool). Either type returns a 400 error on these models.